An engineer at a logistics company is building an internal changelog page that shows, for every build of a dispatch plugin, what it contained, who uploaded it and what they said about it. The Plugins API for Claude Enterprise returns all of this on the plugin version object, the immutable snapshot from one upload.

A plugin object describes its served version, the one that members receive. Each version object carries the same fields for itself: `display_name`, `description`, `manifest_version`, `content_scan`, `components` and `reach`. Two more fields fill the changelog's remaining columns. `release_notes` holds the text supplied with the upload, which claude.ai also shows in its version history. `created_by` identifies the uploader, as in this example of an API key:

```json
"created_by": { "type": "api_actor", "api_key_id": "apikey_01Nq9vN6rT2zH7uW4bX5mR8s" }
```

Comparing `components` across two versions shows which skills, commands or MCP servers were added.